**I'm writing my first escalation to Anthropic about Claude Tag federated agent access. Do I need to say where it happened, or is pasting the error enough?**

Pasting the error alone is not enough. A report to your Anthropic account team about federated agent access, the Claude Tag feature that connects Claude to a gateway, AWS role, Google Cloud identity, or authorization server, should state your organization name and the channel where the problem happened.

Those two items sit alongside the rest of the report: the time of the failing request with its time zone, the error text Claude reported, and the log record from your side of the connection. Send the report once the troubleshooting entries have failed to fix the issue, and never include a token itself.